**Tracking program indicators with status dropdowns**

On Track, Needs Attention and In Progress were the dropdown choices, built with Excel data validation and paired with color-coded status, that Claude supplied for tracking a tech workforce program's progress. They applied to 12 indicators spanning satisfaction, impact, outcome and process measures. For every indicator, the sheet also listed who was responsible, how often and by what method data was collected, the data source, and the target. In Claude Academy's program toolkit example, this sheet was the Evaluation Framework.